Tool runner guidance in the `claude-api` skill, an Agent Skill with Claude API reference material, describes a beta feature. It is covered for seven languages: Python, TypeScript, C#, Go, Java, PHP and Ruby. For cURL, the tool runner is marked not applicable. The skill's other two areas have no such gap, since the Messages API and Claude Managed Agents (beta) are both covered for all eight languages, cURL included.